**Create Plugin success response**

Create Plugin (`POST /v1/organizations/plugins`), in the Plugins API for Claude Enterprise organizations, answers a successful call with HTTP 200 and the Plugin object. In the example response, the Plugin's `id` starts with `plugin_`, both version IDs start with `pluginver_`, and `marketplace_id` starts with `marketplace_`:

```json
"id": "plugin_01JyHfbRkZvD1gW7oTqXc3Ne",
"latest_version_id": "pluginver_01KaZmQpRsTuVwXyZ2b4c6d8",
"marketplace_id": "marketplace_01HxQ3v9KpZ2mTn8RwLc4Ys7",
"served_version_id": "pluginver_01K9wPcHd4Rm2Tx8Vq6Ln3Sb"
```